Error-handling code that watched only for 529 `overloaded_error` during a rapid ramp-up in Claude API usage could miss a different status code after August 11, 2025. On that date Anthropic reported that some customers might receive a 429 `rate_limit_error` in scenarios similar to those that used to return 529. The trigger was a sharp increase in usage, and the cause was acceleration limits on the API.